**What's Claude Slides, and where do I find it?**

Claude Slides is the dedicated starting point for slide decks that grew out of Claude Design, Anthropic's tool for making visual work with Claude. Nate Parrott, who built Claude Design, explained in July 2026 that decks had become one of the things people made with it most often, so they were given an entry point of their own. There are two ways in: you can ask for Claude Slides in any conversation with Claude, or you can start from the Artifacts tab.